Nearly $1 million in annual cost savings for a 10-person team is the figure Postman derives from time savings of up to 1,150 hours per year for each individual developer. These numbers are Postman's estimates, reported in Anthropic's customer case study. The tool they describe is Agent Mode, the AI assistant in Postman that Claude models power.